# How to trace everything one prompt caused in Claude Code

A single prompt can lead Claude Code to make several API calls and run several tools. Its OpenTelemetry events let you gather that activity in one list.

**1. Turn on event export.** Events travel over the OpenTelemetry logs/events protocol and are exported when `OTEL_LOGS_EXPORTER` is configured:

```bash
export CLAUDE_CODE_ENABLE_TELEMETRY=1
export OTEL_LOGS_EXPORTER=otlp
export OTEL_EXPORTER_OTLP_PROTOCOL=grpc
export OTEL_EXPORTER_OTLP_ENDPOINT=http://localhost:4317
claude
```

**2. Find the prompt's identifier.** Submit a prompt, locate its `claude_code.user_prompt` event in your backend, and copy the `prompt.id` attribute. This UUID v4 links the events produced while that prompt was processed.

**3. Filter on that value.** The result holds the `user_prompt` events along with any `api_request` and `tool_result` events from the processing of the prompt.

**4. Expect more than one `user_prompt` at times.** A prompt that Claude Code took from the queue during a turn has `delivery.mode` set to `mid_turn` (Claude Code v2.1.324 or later). Such an event carries the `prompt.id` of the turn already running. The prompt that started the turn has no `delivery.mode` attribute.

**5. Put the events in order.** Sort on `event.timestamp` first, and let `event.sequence`, a per-process counter, settle events with identical timestamps. The same order is the right one if you widen the query to a whole session. A session resumed without forking retains its `session.id`, yet its sequence numbers then come from the process that resumed it. Later events in the session can therefore show lower numbers than earlier ones, or repeat them.